**The Four Competencies of the AI Fluency Framework**

The AI Fluency Framework is taught in the Claude Academy course "AI Fluency: Framework and Foundations." It describes skilled work with AI as four core competencies. Because each name begins with the same letter, they are known as the 4Ds: Delegation, Description, Discernment, and Diligence.

*Delegation* is deciding which work to do with AI and which work to do independently. Its emphasis falls on the person. Human expertise and judgment remain the foundation of effective collaboration with AI.

*Description* is communicating effectively with AI. A person has intentions and an AI system has capabilities, and clear communication is the bridge that joins the two.

*Discernment* is evaluating what an AI produces and how it behaves. It calls for thoughtful, critical evaluation of outputs so that a person can work within the constraints of the system.

*Diligence* is making sure that collaboration with AI is responsible. It covers accountability, transparency, and responsibility in the work a person does with AI.

Each competency answers a different question about the same piece of work. Delegation asks whether the task belongs with AI or with the person alone. Description asks whether the person's intentions have been conveyed clearly. Discernment asks how the AI's outputs and behavior hold up under critical review. Diligence asks whether the work was done accountably, transparently, and responsibly.